Working from a field office with a weak connection, Diego logged a success status for a large download, then found the saved file cut short. His script had trusted the status code alone.

With the Compliance API's Artifact version download, `GET /v1/compliance/apps/code/artifacts/{artifact_id}/versions/{version_id}`, a `200` doesn't prove the whole body arrived. An error after the download has started stops the body early, with the `200` already sent. This happens, for example, when a file stored compressed is too large once decompressed. A download that runs past a time limit stops the same way, so a large ZIP archive can end early on a slow connection.

For a single file with no `Content-MD5` checksum header, the only sign is a transfer that aborts before its last chunk. Diego's script should watch for that abort and treat the download as failed.